**Briefing: what to build and what to configure for Zoom meetings with webhooks**

*Subject.* "Meeting + Webhooks + OAuth Refresh Orchestration" is a reference guide inside the Zoom plugin, a partner-built Claude plugin kept in the anthropics/knowledge-work-plugins GitHub repository. It treats meeting creation, webhook processing and safe OAuth token refresh as parts of one solution that handles all three simultaneously.

*What happens at runtime.* A client request leads the app to call `TokenBroker.getToken()`, where `TokenBroker` is the component that caches access tokens. With that token the app sends `POST /v2/users/{userId}/meetings`, then persists the meeting along with an idempotency key. From that point the direction reverses. Zoom delivers webhooks to the app's ingress, the app verifies each signature and enqueues the event, and a projection worker updates the meeting state.

*What is missing from that sequence on purpose.* No step turns on a webhook subscription. The guide separates two things:

- The receiver implementation is written in the app's code.
- The actual Zoom event subscription is configured at the Marketplace app level.

Its instruction reads: "do not model webhook subscription enablement as a per-request runtime API step unless Zoom exposes a product-specific admin API for that exact surface". The exception is narrow, because the admin API has to cover the exact surface in question.

*Planning consequence.* A team following the guide has work in two places. The token broker, the meeting call, persistence, the ingress, the queue write and the projection worker are built in the application. The subscription that causes Zoom to send events is set on the Marketplace app.